**Telling a refused deep link from a failed connection in the MCP Inspector**

A script driving the MCP Inspector web UI through a deep link (a URL with parameters like `serverUrl` and `autoConnect`) can check the link and the connection separately. A refused link shows `rejected` in `data-deeplink`, an absent one shows `none`, and the remaining value is `parsed`. Connection state is in `data-status`: `disconnected`, `connecting`, then `connected` or `error`, with specifics in `data-error-message`. Both polled attributes sit on `[data-testid="connection-status"]`, so this selector matches an established connection:

```
[data-testid="connection-status"][data-status="connected"]
```